A workload holding a SPIFFE identity, such as one issued by SPIRE, needs three resources on the Anthropic side before it can authenticate to the Claude API: a federation issuer, a service account, and a federation rule. You can send the issuer and rule values to the Admin API, or let the Claude Console create the resources for you. For the Console route, open `platform.claude.com/keys/workload-identity` (the Workload identity page), press **Connect workload**, and pick the **Custom OIDC** option.